The `/claim-chart` skill, part of the `litigation-legal` plugin in Anthropic's claude-for-legal repository, states that it does not serve, file or sign anything. Each output it produces, whether a patent claim chart or a civil element chart, is a draft. Serving and filing are left to an attorney.